Passing `output_dimension` to the Voyage AI API, as in `output_dimension=256`, returns shorter vectors from models that support multiple output dimensions, such as `voyage-code-4`. Those models generate Matryoshka embeddings, which hold coarse-to-fine representations within one vector. The parameter affects vectors as they are being created. Vectors that were saved earlier are shortened another way: keep their leading subset of dimensions, then normalize the result again.